"Add configuration" saves a GitLab connection for syncing Claude organization plugin marketplaces (beta, Team and Enterprise plans) and runs a connection test immediately. An Owner or Primary Owner gets there by finding GitLab and clicking "Connect," or "Add instance" if one already exists, then entering a display name, the hostname, the access token, and a CA certificate for a self-managed instance with a private CA. "Test connection" in the configuration's menu repeats the test. Entering a Project path such as `platform/claude-plugins` and clicking "Test sync access" checks that the token can read the project. The hostname is fixed afterward; changing it means deleting the configuration and adding a new one.